For Claude to have its full note from an earlier step of a tool loop, the app sends back the thinking block that held the note. What the app read from that block and showed as a status line was only a summarized version. This is how progress updates work on the Claude Messages API, where their display setting is in beta: people see a summary, while the block itself supplies the complete note to Claude on the following request.